**Q: I want to read how v2 and v5 of my Claude app handled the same eval case, next to each other. Does the hill-climb tooling do that, or do I open two JSON files?**

The full viewer does it. When `/claude-api hillclimb` builds its report with `build-report.mjs`, side-by-side transcript comparison is part of the output. The same page carries an exec-summary table, trend charts and the per-round diffs, so you can also see what changed between those variants. Everything lands in one self-contained `report.html`, written into the flow directory `.claude/hillclimb/<flow>/`.

If only `build-report-lite.mjs` is on disk, you get a summary table and per-case rows with links to each trace file, and you would compare the transcripts by following those links.